**Q: I'm curious how Claude was involved day to day while Anthropic's test selection service was falling behind. Was it just writing code?**

It also monitored the service. Sachin Malhotra wrote in September 2026 that he started a long-running session in an internal version of Claude Tag dedicated to that job. The service's "listener" records results from every CI run, and whenever it lagged more than 50,000 jobs behind, Claude pinged Malhotra and resumed their conversation on next steps. This went on for months, and he found it helpful not to have to keep reminding Claude of past efforts or context. By his account, Claude often argued in that session for an overhaul, but the team usually settled on another patch.